**Decision Guide: Matching a Task to Katana Cloud Inventory in Claude**

Katana Cloud Inventory is inventory management software for product businesses, and it is listed as a plugin in the Claude marketplace. The cases below pair common situations with what that listing claims.

**If the catalog has not been built yet,** the relevant feature is fast setup. The listing names three starting points: the business's website, a supplier price list or engineering drawings. From these, it says, products, variants and BOMs can be built. BOMs are bills of materials, the lists of components used to make each product.

**If many existing records need changing,** the relevant feature is bulk change. Three examples appear on the listing: restructuring a catalog, swapping a component in every BOM, and posting a stocktake's adjustments in one go. A stocktake is a count of the goods physically in stock.

**If the job involves systems outside Katana,** the listing says that Katana can be combined with a user's store, accounting and team chat connectors, which link Claude to those services.

**If the job repeats,** the listing states that checks and updates can run on a schedule.

**If a reviewer wants the tool names,** the listing gives ten. Two begin with "analytics": `analytics-query` and `analytics-tables`. Two begin with "api": `api-read` and `api-write`. Three refer to endpoints: `get-endpoint`, `list-endpoints` and `search-endpoints`. The remaining three are `get-guide`, `report-feedback` and `search-help-center`.